**I'm budgeting for Claude Mythos 5.2 and figured the newer model costs more than Claude Mythos 5.1. By how much?**

Its per-token prices are lower. Claude Mythos 5.2 charges $8 USD per million input tokens and $40 USD per million output tokens, where Claude Mythos 5.1 charges $10 USD and $50 USD.

| Price per million tokens (USD) | Claude Mythos 5.1 | Claude Mythos 5.2 |
|---|---|---|
| Input | $10 | $8 |
| Output | $50 | $40 |
| Prompt cache reads | $0.25 | $0.20 |

Cache read pricing differs by model, so the $0.20 and $0.25 figures here describe these two models and aren't a platform-wide rate. After moving to `claude-mythos-5-2`, re-baseline cost and latency on your own workload.